A designer named Rui codes occasionally and wants a rule that notices two risky function calls. He has never written a regular expression and needs to know which symbols to use.

Patterns in the hookify plugin from anthropics/claude-plugins-official use Python regex syntax. The basic pieces are `\s` for whitespace, `\.` for a literal dot, `|` for OR, `+` for one or more, `*` for zero or more, `\d` for a digit and `[abc]` for a character class. The hookify help gives four examples:

- `rm\s+-rf` matches "rm -rf".
- `console\.log\(` matches "console.log(".
- `(eval|exec)\(` matches "eval(" or "exec(".
- `\.env$` matches files ending in .env.

The third one fits Rui's case, because `|` lets one pattern cover both calls. He puts `pattern: (eval|exec)\(` in his rule's frontmatter.